**Q: What should I type to get revenue recognition fields from contracts rather than a generic summary of parties and dates?**

Name the fields you need. This is the contract to ledger prompt for Claude Cowork, run against a folder of contracts, your intake template and your policy memo:

```
Extract the ASC 606 fields (performance obligations, standalone selling price, contract term, billing schedule, variable consideration) from every executed contract into the rev-rec intake sheet, and flag any that don't match a standard pattern for my review before booking.
```

Because the prompt lists the exact ASC 606 inputs, the revenue recognition (rev-rec) intake sheet comes back with the columns your policy uses instead of generic contract metadata.